**Design note: SDK versions and API versions in a Go service**

Two version identifiers matter to a Go service that calls Claude: the release number of the Anthropic Go SDK, and the Claude API version, a date such as `2026-10-21`. They are linked.

*How the API version is chosen.* Each request to the Claude API uses some API version. The Go SDK's requests use whichever one was current on the release of the SDK's major version. The major version we depend on therefore determines the API version our service speaks.

*How we change it.* Adopting a newer API version means upgrading the SDK to a new major version. The first release to use `2026-10-21` is 2.0.0, which lives at this module path:

```bash
go get github.com/anthropics/anthropic-sdk-go/v2
```

*What a minor release can contain.* The package generally follows SemVer (semantic versioning) conventions, with two exceptions in which a backward-incompatible change may ship as a minor version:

1. The change touches library internals that are technically public but were not intended or documented for outside use.
2. The change is not expected to affect the vast majority of users in practice.

*Consequences for our plan.* We schedule a major SDK upgrade as an API migration as well as a dependency bump. For minor upgrades, we check whether our code relies on exported internals that were never documented for external use, since those fall under the first exception.